**`evaluated_permission`: three values, three client actions**

`evaluated_permission` appears on tool-use events and tells the client of a Claude Managed Agents session with async tools (where the agent continues during tool calls) how to treat the call.

| Value | Event | Client action |
|---|---|---|
| `allow` | `agent.custom_tool_use` | Start the tool |
| `deny` | `agent.custom_tool_use` | Do not run it |
| `ask` | any tool-use event | Allow or deny the call |

The client reads the value when the event arrives and does not wait for the session to go idle. A custom tool call that it allows after `ask` starts only once the server echoes the confirmation.